**Picking a winner among three fast configurations: a Claude API example**

A team is shortening the time to a complete answer in a Claude API workload, using a measured latency search over an eval. Users also watch a second wait, so the first decision rule records a limit on it alongside the main wait and its percentile. That limit is held to the same test as the quality bar. All figures here are illustrative.

The quality bar is written with its number, 80, and its test: the lower end of the interval over tasks must be at or above the bar. The bar determines which configurations (combinations of model, effort and thinking) are kept. It has no say over which ones are tested.

Configurations A, B and C all respect the limit on the second wait, and the lower ends of their intervals all reach 80.

On cost, B comes in slightly above the limit per task. The limit is judged on the whole configuration, and B's overage is within the noise measured from two side-by-side baseline runs. B therefore counts as within the limit, as it would against "no more than today's cost".

The test chosen in advance for a difference in seconds cannot separate the three, so they are tied. The tie-break runs in a fixed order:

1. **Higher quality.** A and B score 86 and C scores 83, which removes C.
2. **Lower cost.** A is cheaper than B, so A is chosen.
3. **Fewer changes from the baseline.** This would have decided only if A and B had also matched on cost.